`agents/[identifier].md` is the agent file created in Step 4 of the plugin-dev AI-Assisted Agent Generation Template, from the JSON that Claude generated. The frontmatter is the block between `---` lines at the top. `identifier` fills its `name`, `whenToUse` fills its `description`, and `systemPrompt` becomes the Markdown body below it:

```markdown
---
name: [identifier from JSON]
description: [whenToUse from JSON]
model: inherit
color: [choose: blue/cyan/green/yellow/magenta/red]
tools: ["Read", "Write", "Grep"]  # Optional: restrict tools
---

[systemPrompt from JSON]
```